**An unreadable-looking header value is still exposed**

A header value that looks scrambled is not necessarily protected. In Model Context Protocol (MCP) traffic over Streamable HTTP, text wrapped as `=?base64?{value}?=` was encoded so that non-ASCII characters, edge whitespace or control characters could be represented safely, not so that it would be secret. SEP-2243 (created 2026-02-04, now Final) tells server developers they SHOULD consider that nothing here is encrypted, and that they SHOULD NOT annotate passwords, API keys, tokens or PII with `x-mcp-header`. The warning concerns the Base64 encoding of `Mcp-Param-{Name}` values.